**Got a 400 when deleting a skill version through the Claude API. How do I tell what kind of 400 it is?**

Read `error.details.error_code` in the response body. The beta Delete Skill Version endpoint, `DELETE /v1/skills/{skill_id}/versions/{version}`, lists two specific codes that appear in that field, and both arrive with HTTP status 400:

- `claude_code_key_creator_not_member`
- `organization_on_hold`

Because the two share a status, the status number alone won't separate them, so branch on the error code instead. Your handler also needs a fallback path, since this method, like any other Claude API method, can return the general HTTP errors as well as these two codes.